Four employees left a design studio, and the HR coordinator had them removed from the studio's Claude Enterprise organization the same day. She told the bookkeeper to expect lower costs, but the bill didn't move.

Removing a member and reducing the seat count are different actions on Claude Enterprise plans. When a member is removed, their seat becomes available to assign to someone else. The total seat allocation stays the same, and so does the bill. The studio now has four open seats for future hires.

Lowering the bill requires reducing the total seat allocation. On a self-serve Enterprise plan, seats can't be removed during the annual term and reductions take effect only at renewal. On a sales-assisted plan, the organization contacts its account manager to discuss the change.